**Briefing for a budget owner: what the Claude Opus 4.6 line item contains**

*Where the model can be bought.* Engineering teams can reach Claude Opus 4.6 through Anthropic's Claude API, through Microsoft Foundry, through two AWS options (Claude Platform on AWS and Amazon Bedrock's bedrock-runtime), and through two variants of Claude Models on Google Cloud, one Google managed and one Anthropic managed. That makes six platforms to ask about when tracing usage.

*Why input shows several rates.* Prices are quoted per MTok, a million tokens. Ordinary input to Claude Opus 4.6 is $5 and output is $25. Prompt caching adds three more rates. Placing tokens in the 5-minute cache costs $6.25, placing them in the 1-hour cache costs $10, and reading cached tokens costs $0.50. A charge above $5 for input tokens is thus consistent with a cache write.

*Why one caching percentage won't work in the spreadsheet.* The $0.50 read price is 10% of base input, which is the Claude Opus 4.6 rate. Other models are billed differently:

- 5% of base input: Claude Sonnet 5.5, Claude Sonnet 5.6, Claude Opus 5.5, Claude Opus 5.6
- 2.5% of base input: Claude Mythos 5.1, Claude Mythos 5.2, Claude Fable 5.1, Claude Fable 5.2

Give each model its own row.

*What a migration request means.* Claude Opus 4.6 is a legacy model, and Anthropic suggests considering Claude Opus 5.6, the current Opus. Its listed rates are $1 lower per MTok of input ($4) and $5 lower per MTok of output ($20), a 20% reduction in both.